Not every part of a Claude Code self-hosted environment reaches Anthropic by way of the self-hosted Agent Proxy, the public beta proxy that you run in your own network. Runners and their sessions send requests to that proxy, but one component does its polling straight to Anthropic. It is the orchestrator, the optional piece responsible for starting on-demand runners.